Someone who wants to connect sources and then search processed documents can find a plugin for that purpose in the Claude marketplace on claude.com. The plugin is called Unstructured Foundation. Its listing sums up the purpose in one sentence: "Connect sources and search processed documents with Unstructured Foundation." The plugin makes these functions available through MCP, the Model Context Protocol.